A finance lecturer wants a working example to show her students: AI agents that read public company filings and report back through a web page she can host herself. The Research Desk fits that request. It is a hands-on workshop for Claude Managed Agents, kept in the `research-desk/` directory of the GitHub repository anthropics/cwc-workshops, which holds materials from Anthropic-run Code with Claude workshops.

Participants build an equity research desk that reads SEC filings with the Python library `edgartools`, behind a self-hosted web console. The full guided walkthrough is the file `WORKSHOP.md`. Before she plans a course around it, she should note its status, which the README states as "Workshop sample code. Not maintained and not accepting contributions."